Bubble Letter Generator, a plugin in the Claude marketplace, offers bubble letters in four forms according to its listing. It can make a colored sign. It can draw the letters in graffiti style. It can make a page to color in for each name. It can also produce letters that are meant to be cut out and put on a wall.